Using External Storage, the Claude API's beta way of registering a bucket from your own cloud account, depends on Anthropic's approval. That approval can be missing for the organization or for the Workspace, and storage bound to a user profile can also lack approval for that profile. In any of these cases your Anthropic account team is the place to turn. The API reports the missing approval as HTTP 400 with the error code `grant_required`:

```
error_code: "grant_required"
```